Elif juggles several tickets a day in Claude Code. Her habit is to keep everything in one endless conversation, because she worries about losing project knowledge or an earlier discussion.

Claude Code has four commands for moving between conversations, each for a different moment. When she starts a new ticket, `/clear` begins fresh while keeping project memory. When yesterday's ticket is reopened, `/resume` returns her to that earlier conversation. If she wants to try a different direction from where she is now, `/branch` branches the current conversation. If she wants a copy of the conversation in a new background session, `/fork` makes one.

`/branch` and `/fork` both start from the current conversation, and `/fork` is the one whose copy becomes a background session.